# Interface specification: the handler layer for browser use

**Purpose.** This specification applies to Python applications that process calls from the browser use tool (`browser_toolset_20260801`) themselves. The Python and TypeScript SDKs also offer a browser toolset class, in beta, as an alternative.

**Structure.** The tool-call step has two layers. Member handlers wrap the browser automation and return result content. A batch processor above them runs the blocks in order, dispatches each to a handler, echoes `toolset_name`, and applies the halt rule, which stops execution after the first failure. The ordinary agent sampling loop calls the batch processor, with the browser toolset listed in `tools`.

**Return types.**

1. `navigate` receives `url` and returns text.
2. `type` receives `text` and returns text.
3. `screenshot` returns a content list containing an image block: the captured viewport as base64 `image/png`.
4. A real executor adds a `browser_state` block to navigation and tab-management results.

**Click targets.** The `left_click` handler receives `tool_input["target"]` in one of two forms. A target of type `"ref"` names an element reference obtained from `read_page` or `find`. Otherwise it gives a viewport coordinate.

```python
def click(target):
    if target["type"] == "ref":
        return f"clicked {target['ref']}"
    return f"clicked at ({target['x']}, {target['y']})"


def handle_browser_action(name, tool_input):
    if name == "left_click":
        return click(tool_input["target"])
    # other members go here
    raise ValueError(f"Unknown or unimplemented member: {name}")
```

The strings above are stand-ins for real automation.

**Unsupported members.** A call may name a member that was disabled or never implemented. Dropping that block is not permitted. The dispatcher raises, and the batch processor catches the exception and answers the block with `"Error: ..."` content and `is_error: True`.